Two lines about 8 pixels apart, close to a real crossing, led the model to a confident wrong answer (Widget-A) in 90% of recorded tries, 36 of 40. Once it could request magnified crops, it examined the crossing several times, tightening the crop each time, and gave the right answer (Widget-E) in all 40 tries. Both counts come from repeating a single self-generated chart question, the demonstration problem of the Claude Cookbook zoom tool notebook, whose code uses claude-fable-5.